**What the Anthropic SDKs retry, and what lies behind those errors**

Among the HTTP errors that the Claude API returns, the Anthropic SDKs retry two groups without any application code: 429 and the 5xx statuses. They wait between attempts with exponential backoff, a schedule in which each pause is longer than the previous one, and by default they use `max_retries=2`. The two groups have different origins.

A 429 reflects a limit that applies to the caller. The familiar limits are measured per minute, one on requests (RPM), one on input tokens (ITPM) and one on output tokens (OTPM), and exceeding any of them triggers the error. Claude Opus 5.6 and Claude Sonnet 5.6 add another: an organization that has consumed its share of time for compiling JSON output schemas gets a 429 with the error code `schema_compilation_rate_limit_exceeded`. Amazon Bedrock and Vertex AI report that same condition as a 529. One kind of 429 is beyond the reach of retries altogether. When the usage tier's monthly spend cap has been reached, attempts keep failing until access resumes.

A 500 Internal Server Error originates on Anthropic's side. It signals either a temporary service issue or a bug in how the API processed the request, and its error type is `api_error`. Retrying with exponential backoff is the recommended response, which matches what the SDKs already do. A 500 that persists is a reason to check status.anthropic.com.